Interleaved thinking, Claude's reasoning between tool calls, can be encouraged with one sentence in the system prompt. The line asks the model to consider each result and plan before its next action:

```text
After each tool result, reflect on what it shows and plan your next step before you act.
```

This instruction is useful when a model with adaptive thinking, such as Claude Opus 5.6, moves on too fast after a tool returns. Raising effort is the other option for the same problem.